Rather than copying rules around, Viktor's review guidelines point to the team's style guide with a link. It worked until a pull request edited that style guide, and the automated review ignored the guidelines entirely.

His repository uses Code Review, the Claude Code feature that reviews GitHub pull requests using instructions from `REVIEW.md`. When a `REVIEW.md` links to a file or folder that the pull request changes, and the review can't leave out only the lines with that link, the whole file is skipped. The **Claude Code Review** check run then says "they link to a file this pull request modifies, or carry more links than the review checks".

The fix is to write the rule in `REVIEW.md` itself instead of linking out to it. Since the same message also covers more than 64 links and malformed links, Viktor rules those out as well.